A glossary note for one client has vanished from a translation agency's agent, and the project lead asks what happened to it. The developer assumes that the note's history disappeared along with the note and starts searching old backups.

In Claude Managed Agents memory stores (beta), each change to a memory creates an immutable memory version, and those versions belong to the store, not to the individual memory. Deleting a memory leaves its versions in place, so the audit trail covers deleted memories too. The developer can list the store's version history, newest first, with the Python SDK:

```python
versions = client.beta.memory_stores.memory_versions.list(store.id)
for version in versions:
    print(f"{version.id}: {version.operation}")
```

Retrieving a single version also returns its full `content`. Time matters here: versions are kept for 30 days after they're written, and the exception for recent versions applies to live memories.